Amara has just cleared the problem that kept Claude Code from following up on her merge request. That follow-up is a watch, Claude's ongoing work after `/ship`'s review or after `/steward`. Her change was already reviewed, and she doesn't want to sit through that again.

Which command to type depends on the case. `/ship` is right if Claude's message says to run `/ship` again, or if the branch is on GitHub and has no pull request. In other cases, `/steward` starts the watch with no second review; if the branch has no pull request, she has to open one first.

Her GitLab merge request is open and the message didn't ask for `/ship`. She originally named a base branch, so she includes it again:

```
/steward origin/develop
```